A technology journalist has heard that an AI agent at a delivery company ships code daily, and she needs numbers that give readers a sense of scale. The agent is Herogen, Delivery Hero's autonomous software delivery agent. In a Claude customer case study, Delivery Hero reported that Herogen produced more than 100 merged pull requests per day; a pull request is a proposed code change for review. That came to about 9% of all the company's PRs. Adoption was still partial at the time: only about 15% of Delivery Hero's engineers were using the agent. For a human comparison, Rodrigue Schäfer, Vice President of Platform, noted that this daily volume is what a typical engineer produces in an entire year. The journalist can print the 9% share beside the 15% adoption figure and credit the yearly comparison to Schäfer.